**Paused memory and a move to a new device**

Memory that a user paused on the old device gets written to the zip file, yet the new device doesn't import it. Without a pause, memory moves, and project memory moves with it. Chats and tasks also make the move along with their attachments and output files, as do certain preferences, including prompt suggestions and keep-awake settings. This describes the export and import feature of Claude Desktop on third-party (3P), which needs version 4.23118.0 or later on both devices.